**Notebook works. How do I cron it and know when it fails?**

Use `scheduled_review.py`, the companion script to the Claude Cookbook recipe "Build a scheduled repository reviewer". It puts the same Claude Agent SDK reviewer on cron. The script prints `VERDICT` lines and completion lines designed to be found with grep, so you can search your logs for each run's outcome. Failures go through a narrow `except ResultError` path that exits non-zero, which gives your scheduler a failure signal. `ResultError` is the typed exception added in `claude-agent-sdk` 0.2.140 for Python, so install that release or a later one.